**I assumed `anthropic_workspace_rate_limits` would show every limit that applies to my workspace, but some seem to be missing. Doesn't it list them all?**

Not by default. In this data source from the Anthropic Terraform provider, each item's `limits` list normally contains only the limiter types that have a workspace-level override. Values that the workspace simply inherits from the organization are left out.

To see those too, set the optional Boolean `include_inherited` to `true`:

```hcl
variable "workspace_id" {
  type = string
}

data "anthropic_workspace_rate_limits" "all" {
  workspace_id      = var.workspace_id
  include_inherited = true
}
```

The data source then also lists the inherited limiter values, including groups for which the workspace has no override at all. Each value is marked by its `source` attribute.